A university lecturer wants her students to run a published coding agent in the department's own cloud account. She needs to estimate the work: can they copy it and go, or must they rewrite parts of the program?

The project is riv2025-long-horizon-coding-agent-demo, which Anthropic built for the AWS re:Invent 2025 demo and has since archived. According to Part 4 of its LEARNINGS.md, the repository contains hardcoded values and structural issues that "must be changed" before anyone other than the original author can use it. The same passage states: "None require logic changes — they are all configuration-level fixes."

Examples include the original account number in `bedrock_entrypoint.py` and the region `us-east-1` written into GitHub Actions workflow files. Her students should plan for configuration edits. The README also warns that the code is unmaintained and is a starting point, "not a production-ready template".